**Where to find `disable_operator_only_auth` in the Console**

`disable_operator_only_auth` appears in the Claude Console under the label **Disable operator-only tokenless authentication**. To enable it, open the app's **Client authentication** tab, find the setting under the operator service account, turn it on, and confirm in the dialog box. Turning it off again restores operator-only authentication, the Linked billing default in which the operator service account can bill linked customers without their access tokens. The feature is part of Claude Platform OAuth, a Beta Service.